Carrying information from one conversation to the next is a different problem from keeping the context of a conversation under control. Anthropic addressed both on the Claude Platform on September 29, 2025, with one beta for each. For automatic management of conversation context, the beta was context editing. For letting Claude store and consult information across conversations, it was the memory tool, which no longer required a beta header as of February 17, 2026.